Logged reasoning, actions tested in sandboxed environments, and decisions that human experts must evaluate and approve are the three measures Anthropic credits with making one financial AI system's analysis secure and auditable. The claim appears in Anthropic's article of August 6, 2026, about its work with the investment firm Millennium, and the system in question is the digital risk analyst the two were building with Claude.